Roughly 150k words is the amount of text that fits in 200K tokens, and 200K tokens is the context window of Claude Opus 4.5. A developer can send the model an image along with a written question and receive a written answer, since its inputs are text and images and its output is text. On the synchronous Messages API, that answer is capped at 64K tokens. Claude Opus 4.5 is deprecated and retires on January 22, 2027.